With the first apply done, a developer at a wedding-venue marketplace has Claude off and deletion protection disabled for last season's vendor channel in Slack. What remains is the part that can't be taken back, and she wants the steps in a safe order.

For a channel managed through Anthropic's Terraform provider and the Claude Tag API (beta, available only to Claude Enterprise organizations), the sequence is:

1. Check the channel in claude.ai, since removal also deletes configuration that Terraform doesn't show.
2. Export the transcripts you must keep.
3. Delete the `anthropic_beta_claude_tag_slack_channel` resource block.
4. Run `terraform apply` a second time.

Checking and exporting come first because step 4 permanently removes the channel from Claude Tag, along with its settings, sessions, memory, and other Claude Tag data.